The morning after a parent company tightened rules across all its AWS accounts, a subsidiary's golf tee-time assistant stopped receiving new objects in its Amazon S3 bucket. Nobody had touched the bucket's IAM roles or its KMS key.

Customer-owned storage for Enterprise Frontier Safeguards (EFS, in beta on Claude Platform) can break for reasons beyond those two, and the timing here points to an AWS organization policy. If such a policy now keeps Anthropic out, the fix is to add Anthropic's AWS account to it.

Another candidate is worth ruling out. A workspace can have a customer-managed key, which is listed separately from the bucket's own KMS key. If the workspace has one and it has stopped working, follow the separate Claude Platform procedure titled "If your key stops working."